**Turning off Block requests that mint new credentials (Claude Tag)**

**Block requests that mint new credentials** is chosen at the moment a Google Cloud identity is connected to Claude Tag. Turning it off therefore takes a reconnection: in the **Cloud roles** table, click **Remove** in the identity's row, then connect the identity again with the checkbox cleared. Review the identity's IAM permissions first, because the block is a safeguard on top of IAM and not a replacement for it.